**Timeline: six minutes of a test run with async tools in Claude Managed Agents**

A developer asks an agent on Claude Sonnet 5.5 to run an integration test suite. The session has async tools (beta) enabled, and the suite runs through a custom tool that the developer's application answers.

**Minute 0.** The app sends the task. The agent starts a short script, and the script calls the test tool.

**Seconds later.** The call is now *open*, meaning it has no result. It also *waits on you*, because the result has to come from your application. A call that needs a confirmation waits on you too, and so does one that needs a confirmation or result from your worker in a self-hosted sandbox.

**Minute 2.** The developer writes, "Summarize what this branch changes." The message ends the agent's wait, and the agent replies. In a session without async tools this reply could not happen yet: the agent would be blocked from answering or doing other work until the test result came back.

**Minute 3.** With nothing more to say, the agent waits again. Only three things wake it: a script gives output, a script ends, or a message arrives.

**Minute 6.** The app supplies the test result. The call has a result, so it is no longer open. The result goes to the script, and the script gives its output to the agent.

**Right after.** The agent has three choices each time a wait ends: respond, start more scripts, or resume waiting. Here it answers the app with the outcome of the test run.